**Q: What was going wrong with the AI models Vambe used before it integrated Claude?**

The Claude Platform case study on Vambe, a Chilean startup automating sales chats, lists three technical barriers. First, earlier models lost context mid-conversation, repeated information, or struggled with regional language variations, which mattered because a customer in Mexico City uses different expressions than one in Buenos Aires. Second, other models could not deliver the nuanced judgment that lead qualification requires: telling a customer who is ready to buy from one who is just browsing, then responding appropriately. Third, Vambe's platform was moving beyond chat to real business actions such as updating CRMs, processing payments and scheduling appointments, so it needed a model that could reliably follow complex instructions without errors.